**Why the hook-development skill favors prompts**

Easier maintenance and extension, better handling of edge cases, flexible evaluation logic written without bash scripting, and decisions that take context into account through natural language reasoning are the four advantages that the plugin-dev toolkit's hook-development skill credits to one Claude Code hook type. That type is the prompt-based hook, in which the check is written as a prompt for an LLM to evaluate.